**`inferenceFoundryResource` approval prompt (Claude Desktop v2.2553.0)**

`inferenceFoundryResource`, the required Foundry resource name in third-party (3P) deployments of Claude Desktop, changed in v2.2553.0 (2026-09-17). A value delivered by a bootstrap URL that the user configured themselves, in Settings or a local configuration file, asks that user for approval before it takes effect. Declining quits the app. Because the name is required, each such Foundry install prompts once after updating. No prompt ever appears for values delivered through device management, or by a bootstrap URL that device management set or that `trustBootstrapDelivery: true` covers.